`docker-memory/` is a Claude Managed Agents self-hosted sandbox demo in Anthropic's claude-quickstarts repository that adds a memory store to the Docker setup. Its host side is the same `ant` CLI poller that the baseline `docker/` demo uses. Inside each container runs the Python SDK's `EnvironmentWorker`, which downloads the session's memory store to `/mnt/memory/...`, syncs edits back, and then exits.